**Simplest fix for `credential_host_restricted` is to delete the blocking domain entry, right? I need that host on my Claude Tag credential today.**

Deleting is right only when no host in the entry has to stay blocked. A domain entry that blocks hosts applies wherever its Bundle applies, so first confirm that lifting the block is safe in all of those places.

If it is, update the entry through the Claude Tag API (beta, Claude Enterprise organizations only) so that it lists only the hosts that must stay blocked. A wildcard that covers your host has to be replaced as part of that edit. Delete the entry when nothing remains to list. Should the API refuse the change, make it in claude.ai instead.